**Can a coworker borrow my access through the thread?**

A recruiter wants Claude to pull notes from a tool that only she has linked to her account, and she wants to ask in the hiring team's Slack channel. Her worry is that a colleague could reply in the same thread and get Claude to dig further into her records.

Claude Tag's personal connectors in channels fit this case. A personal connector is a tool connection belonging to one user. Claude uses it in a channel only for that user's own tasks, and only after the user allows it. The work runs with her permissions and is recorded under her name.

If the colleague asks Claude for something in that task's thread, the request runs with the channel's own access, not with her connectors. His request reaches only what the channel could already reach.